Suppose an agent's history ends with Claude calling a tool, and no result has been returned for that call yet. Asking the Claude API to summarize the history at this point gets a rejection. The fix is ordering: deliver the pending tool results, then ask for the summary. This rule applies to on-demand compaction, the `compact-2026-09-04` beta that is triggered by the `compaction` request field.